Auth, webhooks and API access for Zoom come together in a single library called Rivet, which Zoom publishes in the repository `rivet-javascript`. To see Rivet in use, a developer can look at Zoom's standup bot sample, found in `rivet-javascript-sample`. Both repositories sit under github.com/zoom and are among the REST API entries that the Zoom plugin in Anthropic's knowledge-work-plugins repository catalogues.